Jonas inherited a Terraform repository in which a spending cap sends an extra beta header value to Anthropic. The API has stopped accepting that value, and he wants to fix it without tearing down the cap.

The setting is `betas`, an optional List of String argument on the `anthropic_beta_spend_limit` resource of the Anthropic Terraform provider (public beta). It holds values to send in the `anthropic-beta` header, in addition to the `betas` set on the provider itself. Changing only this list updates the resource in place, unlike a change to `scope` or `period`, which destroys and re-creates the limit.

When the API stops accepting a value, the fix has two steps. Jonas corrects the list in his configuration, and then he runs:

```shell
terraform apply -refresh=false
```

As long as he touches nothing but `betas`, the existing limit is updated rather than replaced.